Marcus, an Owner of his logistics company's Claude Enterprise organization, wants to control the thumbs up and thumbs down ratings that dispatchers send to Anthropic. He has been scanning the settings for the word "feedback" or "thumbs" and keeps coming up empty.

He is searching for the wrong label. On Claude Team and Enterprise plans, the organization setting that controls thumbs up / thumbs down feedback to Anthropic is named "Rate chats". It has a toggle, and changing that toggle changes whether members of the organization are able to submit this feedback. A Primary Owner or an Owner can manage it, so Marcus's role is sufficient. Once he looks for "Rate chats" by name, he has the control he was after.